Farida writes a weekly memo on world events for the partners at a small trading firm. She does her drafting in Claude, and she wants the global picture she gets there to come with sources behind it.

World Monitor, a plugin listed in the Claude marketplace, addresses this need. Its listing describes it as bringing source-backed global intelligence into Claude, meaning information about world affairs that is supported by sources. The data comes from the World Monitor MCP server, the service that the plugin draws on for its material.

For Farida, the arrangement has two parts. The World Monitor MCP server supplies the information, and the World Monitor plugin makes it available inside Claude, where she is already writing. The marketplace page for the plugin is at https://claude.com/marketplace/plugins/world-monitor.